The property `PreviousMessageID` is set inside the `Diagnostics` object to use cache diagnostics in the Claude API C# SDK. The object is written with `new()` followed by an initializer, and `...` below stands for the value being assigned. Cache diagnostics runs on the non-beta endpoint, `client.Messages.*`, and its accompanying types are `CacheControlEphemeral` and `ContentBlockParam`.

```csharp
Diagnostics = new() { PreviousMessageID = ... }
```